**Is there a starter managed settings file for Claude Code in a HIPAA-ready org?**

Anthropic recommends these four keys as a starting point for the managed settings that your Claude Enterprise organization deploys:

```json
{
  "forceLoginMethod": "claudeai",
  "forceLoginOrgUUID": "xxxxxxxx-xxxx-xxxx-xxxx-xxxxxxxxxxxx",
  "allowedProviders": ["anthropic"],
  "cleanupPeriodDays": 30
}
```

Replace the UUID placeholder with your organization ID, and check it before deploying. With a wrong value, Claude Code exits at startup for every developer who signs in with a claude.ai account. Have developers back up local work before you deploy.

This is only a sample. Your organization is responsible for deciding what its environment needs and for confirming that its configuration meets those needs.